**Keeping an MCP reference server on a known version**

Three habits apply to anyone launching Model Context Protocol (MCP) reference servers through `npx`, `uvx` or `pip`: name an exact version every time, look up the current version on the package's npm or PyPI page, and change the number once a security fix ships. The exact number is called the pin, like `2026.11.27` here:

```bash
uvx mcp-server-git@2026.11.27
```

Only the named package is fixed this way. The packages that it depends on fall outside the pin.